`strictPluginOnlyCustomization` is a Claude Code managed setting. When an organization sets it to `true`, or to a list that includes `mcp`, Claude Code doesn't load MCP servers from `~/.claude.json` or `.mcp.json`. `claude mcp add` and `claude mcp add-json` therefore exit with code 1 instead of saving a server that would never load:

```text
Cannot add MCP server: your organization's managed settings allow only MCP servers that plugins provide. Install a plugin that provides this server, or ask your administrator to make it available.
```

Before v2.1.284, both commands saved the server and reported success, though it never loaded.